Prompt and agent hooks in Claude Code have had a concurrency cap since version 2.1.312. At most 24 of them run at a time per session, and hooks from sub-agents count toward that number. On top of those, at most 12 more can run that have waited longer than their event's timeout. The release also set a floor on a hook's `timeout` value: anything under 1 second counts as 1 second.